Marcus upgraded the Anthropic.Aws package in his recipe-planning backend because he had heard that it could now trace its own work. His dashboard shows entries for the web server and the database, yet nothing from the Anthropic C# SDK appears.

One registration step is required. Anthropic.Aws version 0.6.0, released on 2026-10-14, added native OpenTelemetry tracing, and an application gets the SDK's spans (the individual records that make up a trace) by adding the SDK's source to its tracer provider. The tracer provider is the OpenTelemetry component where the application lists the sources that it collects from. The source to add is:

```
com.anthropic.sdk.csharp*
```

Marcus enters it exactly as written, including the trailing asterisk. He also confirms that tracing hasn't been disabled, which happens when the client is initialized with `OpenTelemetry = false` or when `ANTHROPIC_OPEN_TELEMETRY=false` is set.